Finding forum discussions and blog articles on real estate investing can be done from within Claude by asking in natural language. The library being searched is that of BiggerPockets, and the tool that makes it reachable is the BiggerPockets plugin listed in the Claude marketplace. Every BiggerPockets member can use this content search after signing in with a BiggerPockets account; no Pro plan or trial is needed for it.